# Design note: describing a PingFederate provider to Claude Desktop on 3P

**Context.** We deploy Claude Desktop on 3P (Claude Desktop with third-party inference) on Google Cloud's Agent Platform, formerly Vertex AI, with Workforce Identity sign-in. Our identity provider (IdP) is PingFederate, and the public client for the app does not have the Refresh Token grant type enabled. This note records three choices in the `inferenceVertexWorkforceOidc` object (since 1.10628.0).

```text
inferenceVertexWorkforceOidc
    clientId                          <client ID of the desktop app registration>
    authorizationUrl                  https://idp.example.com/authorize
    tokenUrl                          https://idp.example.com/token
    omitOfflineAccess                 true
    additionalRedirectReferrerHosts   login.example.com mfa.example.com
```

**1. Explicit endpoints.** The object locates the IdP in one of two ways: an HTTPS `issuer` with OIDC discovery, or the pair `authorizationUrl` and `tokenUrl`, both HTTPS, which the app uses when no issuer is set. We chose the pair. If we switch later, the `issuer` is our discovery URL minus `/.well-known/openid-configuration`, with a trailing slash if the discovery document's own `issuer` value has one.

**2. No `offline_access`.** The app requests this scope to obtain a refresh token for silent renewal, and our client rejects it. That rejection is the only reason to turn on the boolean `omitOfflineAccess`. The cost is a fresh sign-in each time the ID token expires, typically about once an hour. If the client starts accepting the scope, we turn the attribute off.

**3. Extra referrer hosts.** The sign-in callback is accepted when its referrer is the authorization URL's host, `idp.example.com`. In our pilot the app refused callbacks on referrer grounds, and the app log named the hosts it had rejected. We copied them into `additionalRedirectReferrerHosts`, a string of hostnames separated by spaces, which the app accepts in addition to the authorization host.